`Anthropic\Lib\Streaming\MessageAccumulator` is the Claude PHP SDK class that assembles the events of a streamed response into the complete message. The result includes the parsed tool input, the stop reason and usage. It replaces hand-written code that joins deltas, the incremental fragments a stream delivers. In this example, `$stream` is the return value of `$client->messages->createStream()`.

```php
use Anthropic\Lib\Streaming\MessageAccumulator;

$accumulator = MessageAccumulator::forMessages();
foreach ($stream as $event) {
    $accumulator->accumulate($event);
}
if (!$accumulator->isComplete()) {
    throw new RuntimeException('The stream ended early');
}
$message = $accumulator->message();
```